**Evaluating a plugin's source while its local marketplace is broken**

To test a Claude Code plugin without going through its marketplace, point the eval command at the directory that holds the plugin:

```bash
claude plugin eval ./plugins/formatter
```

A directory target is one of two ways past the error "cannot be evaluated where sessions load it", which appears when a plugin is named and its locally added marketplace can't supply it. The other way keeps the plugin name as the target and fixes the marketplace. Put back a missing marketplace folder or a removed catalog entry, according to what the error reports, after inspecting the marketplace with `claude plugin marketplace list`.